`always_ask` is the permission policy under which a self-hosted Claude Managed Agents server denies a `bash` call, with no prompt, when the command holds invisible or control characters. The server refuses because some of those characters can hide text. Windows line endings are a likely source, as are non-breaking spaces that were pasted in. Have the agent write any such character as an escape sequence in the command.